**Server-initiated events (MCP roadmap)**

Server-initiated events are a planned deliverable on the Model Context Protocol (MCP) roadmap, as updated on 2026-11-16, owned by the Tasks & Events Working Group. The work covers channels and subscriptions for push delivery, including webhooks. As MCP takes on asynchronous workloads through Tasks and other events, these extensions are meant to let a server tell a client when work has finished, without relying purely on expensive client-side polling. Like other roadmap items, it may be delivered differently or deferred.